An employment lawyer has finished his research and now needs a client letter by the afternoon, plus a short memo for the file, in formats the client and his assistant can open. The Clio plugin for Claude handles drafting: it turns research into memos, letters, clauses and motions. He asks for the letter and the memo from the research, then revises them in the conversation, tightening a paragraph here and changing the tone there. When the drafts are right, he exports them to Word or PDF, the two formats the plugin offers, and the plugin's tool list includes `export_document`. The plugin requires Clio Work, and available features depend on his plan.